An explicit ask rule in Claude Code keeps the tools it matches from being auto-approved in every permission mode, `bypassPermissions` included. There are exceptions, such as a bare `Bash` ask rule where the sandbox's auto-allow replaces the prompt. Connector tools that your organization set to `ask` get the same treatment, in sessions where that setting reaches Claude Code. A `PermissionRequest` hook or a mod can approve some of the actions that no mode auto-approves.